**Q: So Anthropic says to switch on Claude Code's auto mode for everything from day one?**

No, the advice is conditional. As Anthropic's AI-native SDLC playbook (August 2026) describes auto mode, the engineer still iterates on and approves the plan, and Claude then applies each change without a per-edit prompt.

The playbook says auto-accept becomes the default as guardrails mature, and it lists four: a tuned CLAUDE.md (the context file Claude reads at the start of each session), skills that encode policy, hooks that block unsafe actions, and a test suite Claude can run. Even then, the default applies to routine work, meaning a tight spec.md (the design spec), a small blast radius, and code the tests already cover.